# Troubleshooting: `claude mcp login` Doesn't Use the Expected Proxy or Certificates

**Symptom:** Signing in to a remote MCP (Model Context Protocol) server from Claude Code fails on a corporate network, or seems to take the wrong route.

**Background:** The sign-in requests that Claude Code sends to a remote MCP server are subject to your proxy variables, your Certificate Authority (CA) variables and your client certificate variables. A mistake in those values can therefore surface at sign-in.

**Check 1: where the variables are defined.** For `claude mcp login`, three locations are valid: your shell, `~/.claude/settings.json`, and a managed settings file. If the values sit in project settings or local settings, move them to one of those three.

**Check 2: when they were exported.** Shell variables are read only once, as Claude Code starts. Anything exported or changed afterward is invisible to a session that was already running. Export the values, then launch Claude Code again.

**Check 3: whether another variable takes priority.** Claude Code recognizes lowercase names alongside uppercase ones and stops at the first that is set. The order is `https_proxy`, then `HTTPS_PROXY`, then `http_proxy`, then `HTTP_PROXY`. An old lowercase `https_proxy` left in a shell profile is used ahead of a newly exported `HTTPS_PROXY`, so update or remove it.

**Check 4: how the proxy authenticates.** If the proxy demands an advanced method such as NTLM or Kerberos, the suggested route for Claude Code is an LLM gateway service that supports that method.